The Claude Tag API is a beta that only Claude Enterprise organizations can use. Its Bundle repositories endpoints get and update the GitHub repositories on a Bundle, which gives Claude access to them wherever it is attached in Slack. Calls need an Enterprise Admin API key with `read:claude_tag` to read and `write:claude_tag` to change. An update replaces each list that it sends and removes any repository left out. In the Python SDK:

```python
client = anthropic.Anthropic()

result = client.beta.organization.claude_tag.bundles.repositories.update(
    "capp_011CZkZjLP1cWxj5EtMmdgbq",
    repositories=["acme-labs/*", "acme/api", "acme/web"],
)
```